Where can a Rust client find the agent messages and tool calls that a Claude Managed Agents (beta) session produced while its stream was down? A new stream will not replay them, because it delivers only what happens after it opens. They remain in the session's event history, alongside the events the client did receive and should not act on a second time. The history is read through the sessions events resource:

```rust
let history = client.beta().sessions().events().list(&session.id).auto_pager();
```

With `events` bound to `client.beta().sessions().events()`, the call reads `events.list(&session.id).auto_pager()`.